**Which apt packages do I need before building against the Zoom Video SDK on Linux?**

The Session Join Pattern guide in the partner-built Zoom plugin, part of Anthropic's knowledge-work-plugins repository, refreshes the package index first and then installs nineteen packages in one command:

```bash
sudo apt update
sudo apt install -y build-essential gcc cmake libglib2.0-dev liblzma-dev \
    libxcb-image0 libxcb-keysyms1 libxcb-xfixes0 libxcb-xkb1 libxcb-shape0 \
    libxcb-shm0 libxcb-randr0 libxcb-xtest0 libgbm1 libxtst6 libgl1 libnss3 \
    libasound2 libpulse0
```

The list starts with `build-essential`, `gcc` and `cmake`, followed by `libglib2.0-dev` and `liblzma-dev`. Eight packages carry the `libxcb-` prefix, and the last six are `libgbm1`, `libxtst6`, `libgl1`, `libnss3`, `libasound2` and `libpulse0`. The guide labels these the system dependencies and handles headless Linux as a separate step, where it also installs `pulseaudio`.